**`previous_message_id` on the thread helper**

`thread.previous_message_id` reports the response `id` from which the next turn of a message thread continues. It is an accessor on the Claude SDK helper for this beta feature (header `message-threads-2026-08-12`), where a continue request names the previous response instead of resending the history.

```text
TypeScript:  thread.previousMessageId
C#:          thread.PreviousMessageID
Go:          thread.PreviousMessageID()
Java:        thread.previousMessageId()
PHP:         $thread->previousMessageId()
```